`/portfolio-status`, a skill in the litigation-legal plugin from Anthropic's claude-for-legal repository, loads two files before it builds its rollup:

```
~/.claude/plugins/config/claude-for-legal/litigation-legal/matters/_log.yaml
~/.claude/plugins/config/claude-for-legal/litigation-legal/CLAUDE.md
```

The first, `_log.yaml`, is the log of matters and serves as the skill's source of truth. The second, `CLAUDE.md`, holds the risk calibration, which the skill needs in order to interpret the risk and materiality fields correctly.